An integration might list local sessions successfully and then get 503 Service Unavailable when it fetches their transcript content. That combination is how the Compliance API behaves for an organization whose customer-managed encryption key cannot currently be used. Metadata for those sessions on users' machines continues to appear in listings, while the transcript content requests fail with the 503 status.